Unvetted dependencies and extensions are the second risk in Anthropic's "The enterprise guide to securing coding agents." The guide says agents add both vetted and unvetted dependencies faster than manual processes do, and that extensions instruct the agent the moment they connect. Its example is a request to add JSON schema validation: the agent will find a package, add the latest version and have working code in minutes. That speed can be a risk if agents aren't pointed in the right direction.